**iOS Simulator pane availability and its exceptions**

The iOS Simulator pane is in public beta in Claude Code Desktop on macOS, on the Pro, Max, Ultra, Team and Enterprise plans. Two groups are excluded. Members of an Enterprise organization that has a HIPAA configuration enabled can't use it, and neither can anyone who uses a third-party provider. For these users, a pane that doesn't open when Claude runs the app reflects unavailability.